MCP skills in Claude Code require a Fable model, or Claude Opus 4.8, Sonnet 5, Haiku 5.5, or later. Unless you use a cloud provider, they also require a direct connection to Anthropic with feature flag fetching on. They aren't supported with a custom `ANTHROPIC_BASE_URL`, with `apiKeyHelper`, or with `ANTHROPIC_AUTH_TOKEN`. On a cloud provider, a separate endpoint requirement applies in place of that list of unsupported connections.